Out of habit, an engineer at a sports-statistics site has started provisioning her own servers for an agent that crunches match data. Nothing in the job depends on those machines.

Claude Managed Agents (beta) lets an agent's tools run in either a cloud sandbox or a self-hosted one. Cloud is the recommended choice, unless the tools must run on infrastructure you control. The decision sets who secures the sandbox: Anthropic for a cloud environment, you for a self-hosted sandbox.

Her agent fits the cloud option. Had she needed to self-host, she would take on isolation and hardening and would limit the sandbox's traffic in her own firewall. That firewall would limit neither the MCP servers the agent declares nor the web tools, which run on Anthropic's servers. Environment variable credentials would also be unavailable.